**Q: Hi! I'm starting law school and everyone keeps talking about briefing cases and making outlines. Does Claude for Legal have anything for students, and will it use my own format?**

A: It does. The law-student plugin in Anthropic's Claude for Legal repository begins with `/law-student:cold-start-interview`, an about-you interview that covers your classes, the bar and your learning style. Two commands handle the tasks you mention, and both follow your format. `/law-student:case-brief` briefs a case in the format you prefer. `/law-student:outline-builder` builds an outline in your format, or extends one you already have.

```
/law-student:cold-start-interview
/law-student:case-brief
/law-student:outline-builder
```